Did setup ever pass with a setup token from a different tunnel? For a Claude Enterprise MCP tunnel install with a wrong ID, that answer must be no, and the correct tunnel's page must also list the install's connect token and an unrevoked certificate authority (CA) fingerprint for it. With all three satisfied, go directly to **Deploy the correct value**; otherwise get credentials for the correct tunnel first. On research preview tunnels, release 3.0.0 or later is required.